A Claude Code plugin can let each project pick strict, standard or lenient validation by storing the choice in `.claude/my-plugin.local.md`:

```markdown
---
validation_level: strict
max_file_size: 1000000
allowed_extensions: [".js", ".ts", ".tsx"]
enable_logging: true
---
```

A hook or command reads `validation_level` from this frontmatter into a variable named `LEVEL`, and a bash `case "$LEVEL" in` statement then has one branch each for `strict`, `standard` and `lenient`. The plugin-settings skill, found in the plugin-dev plugin of anthropics/claude-plugins-official, documents this under the name "Configuration-Driven Behavior".